**I assumed zero data retention covers everything on Claude Platform. Do Managed Agents transcripts vanish once a session stops running?**

They don't. Claude Managed Agents, currently in beta, is not eligible for zero data retention (ZDR). The single exception is self-hosted Managed Agents under Legacy ZDR. A Managed Agents session is a stateful resource, meaning it keeps its history, and its transcript stays stored until you delete it. A session that has gone idle therefore still has its transcript. If you want a transcript gone, deleting it is your step to take.